A scheduling product for gyms keeps each gym's uploaded Claude instructions in a separate area. It serves 800 gyms today, and the sales forecast says 1,500 next year. The developer wants to know whether the design has a ceiling.

It has one. On Claude Platform the instructions are custom Agent Skills, uploaded folders of instructions, scripts and resources, and the separate area is a workspace, the isolation boundary for custom Skills. One workspace per tenant isolates each gym's Skills from those of every other gym. By default, an organization can have up to 1,000 workspaces. The 800 current gyms fit under that number, while 1,500 would not. An organization that needs more workspaces for tenant isolation has to contact its account team, so the developer should start that conversation before the count reaches 1,000.